**A small difference and how to report it**

Two runs of an untouched Claude API setup land half a second apart, and a version with a trimmed prompt comes in a quarter of a second faster. The improvement is smaller than the variation the baseline shows against itself, so claiming a gain would be unsupported. Writing that the trimmed prompt had no effect would be unsupported too, since a real effect could be hidden within that variation. The correct report for any difference inside the run-to-run noise is "can't tell".